srt-proxy, the HTTP proxy that Anthropic's Sandbox Runtime can run on its own, fails closed. It gives each request an id and sends it to the decider, a separate process that answers with verdicts. The request is forwarded only if three things hold: the verdict is a well-formed allow, it carries that request's id, and it arrives in time. Everything else refuses the request.